**When to leave "always allow" out of an approval prompt (Claude Agent SDK)**

An approval UI that offers once, always and no should drop the "always" option for certain tool requests. A TypeScript application can recognize those requests by checking the options passed as the third argument to its `canUseTool` approval callback. The signal is available from Agent SDK v0.3.268 onward, and a Python `can_use_tool` callback won't find it on its `context` argument. The flag to look for is `suppressAlwaysAllowRule: true`.